A JavaScript developer asks Claude Code to install a package from his company's private registry. It works in his own terminal but fails when Claude runs it, and an older Yarn project fails outright.

Claude Code's HIPAA settings example (anthropics/claude-code) hides `~/.npmrc` and the npm, Yarn, Corepack and Bun token variables from sandboxed commands. An install that needs a registry token therefore fails in the sandbox. Yarn 1.x reads `~/.npmrc` on every run, so it fails whenever that file exists.

Moving the token into another configuration file is the wrong workaround. Yarn and Bun files such as `~/.yarnrc.yml` and `~/.bunfig.toml` stay readable, because those tools can't start without them. The README says to keep registry tokens in the variables and not in those files.